`metrics.md` is one of two prose files in the working directory of an eval hill-climbing loop for a Claude-powered app. It is a free-text rubric in markdown that says what each metric means, and the full report viewer renders it. Its companion, `narrative.md`, is an executive summary written by the model running the loop. That summary is rewritten after every round, and a final version is produced when the loop ends.